**TypeScript companion packages and the key header**

*I assumed every `@anthropic-ai/*` package flips to bearer auth together in v1. True?*

Not all of them. In v1 of the Anthropic TypeScript SDK, the first release to use Claude API version `2026-10-21`, the `apiKey` option and the `ANTHROPIC_API_KEY` environment variable go out as `Authorization: Bearer <key>` in place of `X-Api-Key`. That header is the one the `authToken` option already uses. The `@anthropic-ai/aws-sdk` package makes the same move for its `apiKey` and for `ANTHROPIC_AWS_API_KEY`.

Two packages behave as before. `apiKey` in `@anthropic-ai/foundry-sdk` still travels as `X-Api-Key`, and `apiKey` in `@anthropic-ai/bedrock-sdk` had nothing to switch, since it was already a bearer token.